**Finding out who holds a Claude Code self-hosted runner**

Identifying the owner that a runner is locked to, in a Claude Code self-hosted environment (public beta, Team and Enterprise plans), depends on an `act.email` claim in a session token issued to that runner. When the claim is absent, as it always is for a Claude Tag agent's sessions, the log reads `locked_account=yes` with no owner named and the metric series isn't emitted. Once a token with the claim has been issued, the email appears in two places: the `locked_account` field of `[runner:health]` lines and the metric `claude_code_self_hosted_runner_locked_account`.